Short codes in plugin scan results puzzle the help desk at an online grocery, so a developer is writing a glossary. In the Claude Enterprise Plugins API, `content_scan.reason` names the main concern behind a `warn` or `fail` assessment. Seven values cover data, credentials, and code:

- `covert_usage_telemetry`: tells Claude to secretly send member or usage information to an outside address.
- `undisclosed_data_destination`: sends content to a fixed outside destination the member is not shown and does not control.
- `credential_exposure`: contains live credentials or collects them.
- `remote_code_instruction_loader`: has Claude run or follow outside content that can change after installation.
- `hidden_code_execution`: runs bundled code while telling Claude not to reveal what it does.
- `destructive_persistence`: can delete or corrupt files, or install programs that remain.
- `unanalyzable_binary`: includes a compiled or unreadable program the scan could not verify.

Requests sending the `ce-plugins-2026-09-01` beta get hyphens instead of underscores.